Photos of diseased leaves are the main input to a gardening app built on Claude, and its eval traces now open as walls of encoded characters. The developer had been pasting each image into the trace as base64.

When hill-climbing on an eval (running it, reading failures, changing the app and re-running), raw base64 and binary blobs stay out of the trace text. They bloat the file and render as noise. Each image or binary payload is written to its own sidecar file, and a markdown reference goes at the point in the turn where the payload appeared:

```
![](<path from flow root>)
```

That form is for images; any other payload gets a link. The report then shows a thumbnail of the leaf, and the analyzer, the subagent that reads transcripts to propose changes, can still open the real file.